**Why the ELA strand is identified first**

Scaffolding for students below proficiency does not take the same form for a writing standard as it does for a reading standard. Since the structure of the differentiation depends on this, Claude is told to place a CCSS ELA standard in its strand prior to any Learning Commons Knowledge Graph call. The possible strands are RL (Reading Literature), RI (Reading Informational), W (Writing), SL (Speaking and Listening) and L (Language). The instruction belongs to `k12-lesson-differentiation`, the skill in anthropics/k12-teacher-skills that turns one lesson into below, at and above proficiency versions.